The spend limit, `Who can tag Claude` and blocked connectors are three of the enforced controls for Claude Tag, Claude working in a team's Slack. The spend limit stops new work in a channel once either limit is reached. `Who can tag Claude` decides who can use Claude Tag at all. A connector that the organization blocks under Organization settings › Connectors is stopped when a member's own claude.ai connectors serve that member's request in a channel.